**Meeting device-based Conditional Access with Claude Desktop on 3P**

An organization whose Microsoft Entra ID tenant enforces device-based Conditional Access policies needs a sign-in method that satisfies those policies. Claude Desktop on 3P offers one that replaces the browser and device-code flows: the Entra sign-in runs through a native component of the operating system. That component is the OS identity broker, which exists on Windows and macOS but has no Linux equivalent.